**A 400 caused by the organization's type**

Only Claude Enterprise organizations are supported by the Claude API's RBAC Roles API. When a request to list roles at `GET /v1/organizations/rbac_roles` comes from an organization whose type the endpoint does not support, the response can be HTTP status 400. Reading `error.details.error_code` in the body identifies this cause: the value there is `organization_type_not_supported`.